Turkish, Polish and Vietnamese have no published per-language score for Claude Fable 5.2, Claude Opus 5.6, Claude Sonnet 5.6 or Claude Haiku 5.5, yet a team should not conclude from this that such languages are unsupported. Claude's abilities reach many languages that were never given a benchmark row. The way to learn how well a particular language works for a product is to test it on the product's own use case. The published figures, covering only English plus 14 other languages, come from the Global-MMLU benchmark.